People in a third-party (3P) Claude Desktop deployment may hit their token limit earlier in long tasks after the 2026-12-10 update. Version 19.9903.0 broadened the tally to cover the entire output of every model call during Claude's work, subagents' calls among them. The setting whose counting changed is `inferenceMaxTokensPerWindow`.